Elena looks after Claude in Slack for a logistics firm on the Enterprise plan. A warehouse systems lead asks to take over setup of his own channel, and another lead who has changed teams should lose that job. Elena's custom role includes the **Claude Tag Admin** permission, which lets her administer Claude Tag without the Owner role, yet she can't make either change.

Both requests concern channel managers, members of the Claude organization who set up Claude in specific channels without being Owners. An Owner can add or remove channel managers. A Claude Tag admin can do so only if their role also sets **Identity & Access** to **Can manage**.

Elena can pass the two requests to an Owner, or ask the Owner to set **Identity & Access** to **Can manage** on her custom role so that she handles such requests herself.